**New to this: how should I lay out captured requests for a preserved-thinking audit, and how many do I need? Thousands?**

Far fewer: ten to thirty conversations are enough. Preserved thinking is the Claude API feature, on models such as Claude Fable 5.1, that ties each `thinking` block to the history before it, and the audit looks for edits to that history. Give each conversation its own `.jsonl` file and write one request body per line, in send order. The diff script takes such a file directly:

```text
python3 shared/preserved-thinking-migration/prefix_diff.py captures/conversation-0001.jsonl
```

There is no need to collect a second dataset later. These files also form the test slice that you replay against the API to get its own diagnosis of the breaks.